Real-world assessments, not multiple-choice tests, are how Anthropic says employees should show AI proficiency before earning a credential. The credentials themselves should come in several levels, beginning at foundational literacy and reaching advanced practitioner status. These are the design points for the certification programs that Anthropic proposes to organizations in its Enterprise AI Transformation Guide.